**Q: How do I change the menus and colors on a tinydot site using the Tinydot plugin? Is it all one config file?**

Use the /customize command, and no, two places are involved. In the Tinydot plugin for Claude, /customize changes a tinydot site's settings and look. Menus, lists and pages are handled in `settings.json`. The colors of the site's template are set elsewhere, in the frontmatter of the root `index.md` file. A change to a menu therefore goes through `settings.json`, while a change to the template's colors goes through the root `index.md` frontmatter, and the same /customize command covers both.